Model Context Protocol (MCP) groups follow rules that are common to all of them, and each one also describes what is specific to itself. The group-specific material, covering mission, scope, leadership and operations, goes into a structure called the Charter Template. The common rules, which bind every Working Group and Interest Group while asking less of Interest Groups where appropriate, are called Group Governance. Together these form the two parts of the specification in SEP-2149, a Specification Enhancement Proposal created 2025-01-15 and preserved at Final status as a historical record.